**I usually hit stop when I see Claude going in the wrong direction. That means the message is free, right? This is Claude for Government, if it matters.**

It isn't free. In Claude for Government, a message still counts against your usage allowance if you cancel or close the response while Claude is writing it.

The case where you do get allowance back is a different one. When a request fails because of a problem on the service side, and the failure happens before Claude has started responding, the allowance that request would have consumed is returned to you. That refund is automatic, so you don't need to ask anyone for it.